**Shared rules of the Claude Tag Bundle update endpoints**

Update Bundle, Update Bundle Plugins and Update Bundle Repositories are three beta Claude Tag API endpoints that change a Bundle, an object attached to Slack channels or workspaces.

```
POST /v1/organizations/claude_tag/bundles/{bundle_id}
POST /v1/organizations/claude_tag/bundles/{bundle_id}/plugins
POST /v1/organizations/claude_tag/bundles/{bundle_id}/repositories
```

They have two rules in common. Between two updates, the later one wins. Some Bundles are managed in claude.ai, and an attempt to update one of those through these endpoints returns 400.